**Q: Could someone show me minimal Python SDK code that copes when Claude declines a request?**

Branch on `stop_reason` before reading any content. This example calls Claude Opus 5.6:

```python
client = anthropic.Anthropic()

response = client.messages.create(
    model="claude-opus-5-6",
    max_tokens=1024,
    messages=[
        {
            "role": "user",
            "content": "How do I prevent buffer overflows in C?",
        }
    ],
)

if response.stop_reason == "refusal":
    details = response.stop_details
    explanation = details.explanation if details else None
    print(explanation or "This request was declined.")
else:
    for block in response.content:
        if block.type == "text":
            print(block.text)
```

The refusal branch has two guards. `if details else None` handles a missing `stop_details`, and `explanation or ...` substitutes your own message when the explanation is null. The other branch loops over the content blocks and prints `block.text` only for blocks of type `text`.